# Sending pictures and files that come from different places

A property listing service in Rust wants Claude to write descriptions. Its material is scattered: floor plans on disk, photos at web addresses, thumbnails stored as base64 strings, and brochures already uploaded as files. The developer is about to write a converter that forces everything into one format.

The Anthropic Rust SDK (beta) creates images and documents from bytes, a URL, base64 data, or an uploaded file, so each item can use the matching constructor:

```rust
let bytes = tokio::fs::read("chart.png").await?;
let plan = ImageBlockParam::from_bytes(bytes, Base64ImageSourceMediaType::Png);
let photo = ImageBlockParam::from_url("https://example.com/photo.jpg");
let thumb = ImageBlockParam::from_base64("iVBORw0KGgo=", Base64ImageSourceMediaType::Png);
let brochure = DocumentBlockParam::from_file_id("file_abc123");
```

`from_bytes` and `from_base64` take a media type, here `Base64ImageSourceMediaType::Png`, as their second argument. `from_url` takes only the address, and `from_file_id` takes only the ID of the uploaded file.